**Why a memory kill can't unblock an action in Claude Code**

On Linux and WSL, the kernel kills a command when processes under Claude Code's tool memory cap can't stay within it. If the killed process were a hook that was blocking an action, that action could be allowed. Claude Code rules this out even when `CLAUDE_CODE_TOOL_MEMORY_CGROUP_EXCLUDE=none` (v2.1.246 or later) puts every process kind under the cap: hooks able to block or alter an action's outcome, plus the MCP servers those hooks call, are left out. These exempt hooks are called permission-gating hooks.